**How long do idle session workspaces stick around on Docker Compose, and where's the knob?**

For self-hosted Claude Managed Agents on Docker Compose, the idle limit for `/workspace` volumes defaults to 7 days. The setting is `CMA_SANDBOX_WORKSPACE_KEEP`, and it lives in the `.env` file. A session's volume that is past this limit can be deleted by a check that runs hourly or at a restart.

Pausing the agent may not stop the clock, because idle time can keep counting during a pause. With the default setting, a session that sits idle through a pause of more than a week can lose its files at the next check after you unpause. This variable applies to Docker Compose, and Kubernetes deployments use `dispatcher.retentionDays`.